`workspace:developer` and `workspace:inference` are the only values the Claude API allows for a federation rule's `oauth_scope`, the setting that says what access the rule grants. A rule with any other scope, `org:admin` included, is managed in the Claude Console. An `anthropic_federation_rule` in Anthropic's Terraform provider that lets a workflow manage resources inside its workspace sets:

```hcl
oauth_scope = "workspace:developer"
```